**Q: My impression was that Copy.ai only used Claude for one small feature. Is that accurate?**

That impression is mistaken. Anthropic's case study reports that Copy.ai, a go-to-market AI platform, incorporated the Claude 3 model family across most of its generative AI products. The Claude 3 family consists of Opus, Sonnet and Haiku, and co-founder Chris Lu said the company was using all of them at the time. One purpose stood out: Copy.ai applied these models especially to transform unstructured information into polished, on-brand content for marketers.